**Our team keeps coming back to the same specs and research over months. Which Claude feature fits that?**

Use a Claude project. Projects are knowledge hubs in the Claude apps, and they are best for three things: long-term context, reference materials and team collaboration. Your situation touches all three. Upload the specs, meeting notes and research documents to the project, and Claude draws on them across every conversation within that project. Skills, the folders of instructions, scripts and resources that teach Claude how to carry out a task, suit a different need, namely repeatable workflows. You could add one later if the team also wants Claude to follow a fixed procedure when working with that material.